To list, get, create, update, delete or trigger a notification endpoint on the Vybit platform, Claude has one named tool per action. Vybit calls an endpoint a vybit, and the tool names use that word as a prefix: `vybit_list`, `vybit_get`, `vybit_create`, `vybit_update`, `vybit_delete` and `vybit_trigger`. The set belongs to the Vybit Notifications plugin in the Claude marketplace.